A shared HTTP wrapper at a language exchange marketplace adds the same headers to every Claude API call, including one line nobody has touched in a while:

```
anthropic-beta: user-profiles-2026-09-04
```

Now the trust team reports two bugs. Retrieved user profiles show nothing about restrictions or bans, and a list request filtered to restricted users fails with a `400`.

Both trace back to that header. When `anthropic-beta` has `user-profiles-2026-09-04` or an earlier user profiles beta, responses leave out `enforcement_status` (the profile's summary status) and `enforcement_actions` (its open restrictions and bans). In the same requests, the `enforcement_status[]` list filter returns a `400`.

Removing that beta from the requests brings back the two fields and lets the filter work. Switching to an older user profiles beta doesn't help, because earlier ones behave the same way.